**Q: We're on an Enterprise plan, so I assume every Claude Code session gets the built-in mod guard. True?**

Not every session. The guard, a built-in policy mod that loads before user-installed mods, loads when either condition is met: the machine has managed settings or a `managed-mcp.json` file, or the session runs on `/login` credentials for a Team or Enterprise plan. Someone using an API key, Amazon Bedrock, Google Cloud's Agent Platform, or Microsoft Foundry gets the guard only on a machine with managed settings or `managed-mcp.json`. A session running on a long-lived `CLAUDE_CODE_OAUTH_TOKEN` doesn't count as that login either, even when a Team or Enterprise login is stored on the same machine.